Aiko, a student, finds a long column of identical blue bubbles monotonous in the Claude Desktop app's Code tab and wants her messages to come in a few different shades.

Her Claude Code mod, a plugin that passes a message `style` object to `$.theme.set`, can vary them. `UserMessage` or `AssistantMessage` may be a list of up to four objects in place of a single object:

```javascript
const style = {
  UserMessage: [
    { backgroundColor: '#1d5fd1', color: '#ffffff', padding: 12 },
    { backgroundColor: '#e9e9ec', color: '#1c1c1f', padding: 12 },
  ],
}
```

Each message gets one of the objects and keeps it. The objects are handed out in no set order, so Aiko shouldn't expect strict alternation. This requires Claude Code v2.1.329 or later in the Code tab, and the terminal, VS Code extension, and mobile app show unstyled messages.